The first invoice for an aquarium shop's fish-care bot is smaller than predicted. Its developer uses prompt caching for the species guide that accompanies each question, and he had priced every re-read of that guide at one tenth of the normal input rate.

On Claude Sonnet 5.6, a cache read costs 5% of the base input price. With input at $2 per million tokens, that is $0.10, half of the $0.20 in his forecast. The percentage depends on the model:

- 5%: Claude Sonnet 5.6, Claude Sonnet 5.5, Claude Opus 5.6, Claude Opus 5.5
- 2.5%: Claude Fable 5.2, Claude Fable 5.1, Claude Mythos 5.2, Claude Mythos 5.1
- 10%: models outside those two groups

He replaces the single multiplier with a rate for each model. Each percentage applies to that model's own input price, so 5% on Claude Opus 5.6, whose input costs $4, works out to $0.20 per million tokens.